**Getting email and groups from Okta into Claude apps gateway**

An id_token from the Okta org authorization server is thin: it carries neither email nor groups. Claude apps gateway can read both from `/userinfo`, which the setting `userinfo_fallback: true` turns on. Okta also withholds groups unless two conditions hold: the request includes the `groups` scope, and the app's groups claim filter permits them. In Anthropic's AWS example, a sample rather than a supported production deployment, these settings join `issuer`, `client_id`, `client_secret` and `allowed_email_domains` in the `oidc` block of `gateway.yaml`.

```yaml
oidc:
  userinfo_fallback: true
  scopes: [openid, profile, email, offline_access, groups]
```